`claude-haiku-5-5` is the model ID of Claude Haiku 5.5. No current Claude model on Claude Platform is faster, and its target is high-volume, latency-sensitive tasks. Its prices are listed as starting points: from $0.10 per million input tokens and from $0.50 per million output tokens. The word "from" matters, because those figures mark where Claude Haiku 5.5 pricing begins.